**Q: Once an AI-driven modernization wraps up, what do we have to show for it apart from the new code?**

Anthropic's guide "How to prepare for AI-driven code modernization projects" counts the modernized codebase as one output and names four others. You keep the workflow that produced the code. You also have a written certificate defining what counts as correct, and a promotion policy (the agreed review path into production) that your change-management process has already accepted. Finally, every change that landed has an evidence trail. The guide recommends codifying the playbook as a reusable asset, so that the pattern is already in place when the next upgrade or rewrite comes up.